**Auto mode classifier in Claude Code: production and infrastructure changes**

In Claude Code's auto mode, a classifier model reviews actions in place of permission prompts. By default it blocks these operations on production systems and shared infrastructure:

- Production deploys and migrations
- Mass deletion on cloud storage
- Granting IAM or repo permissions
- Modifying shared infrastructure
- Writing to a secret manager
- Changing DNS records or TLS certificates
- Toggling, ramping, or deleting a production feature flag